A QA engineer is writing mock responses for a service that removes credentials from Claude Tag Bundles. She wants a test for every endpoint-specific failure that comes with HTTP status 400, and so far she has only a generic stub.

The Claude API's beta Delete Bundle Credential endpoint (`DELETE /v1/organizations/claude_tag/bundles/{bundle_id}/credentials/{credential_id}`) lists three error codes under status 400:

- `bundle_attachment_not_supported`
- `bundle_on_call`
- `credential_read_only`

Each one appears as the value of `error.details.error_code` in the response body, so her mocks should place the code in that field. The third, `credential_read_only`, means that the credential is read-only and is changed in claude.ai. Three tests cover these cases, and she should keep the generic stub too, since the endpoint can also return the API's general HTTP errors.